Full-feed ingestion of the Compliance API Activity Feed, meaning a read of `GET /v1/compliance/activities` with no `activity_types[]` filter that excludes Security posture activities, calls for two checks. The first concerns unrecognized values: the handler should pass through any `type` or field value that it does not know. The second concerns late activities: an `org_security_control_attestation_updated` activity can become queryable with a `created_at` already in the past, so the integration needs the 4-hour re-read on every run and the 15-day re-read once a day.